`input_examples` differs from the MCP connector, Claude's beta for calling remote MCP server tools, in needing no beta header and no beta namespace. It is a plain field on a normal `tools` entry that shows Claude how to call the tool. Here `location` is required and `unit` is optional:

```json
{
  "name": "get_weather",
  "description": "Get the current weather for a location",
  "input_schema": {
    "type": "object",
    "properties": {"location": {"type": "string"}, "unit": {"type": "string", "enum": ["celsius", "fahrenheit"]}},
    "required": ["location"]
  },
  "input_examples": [{"location": "San Francisco, CA", "unit": "fahrenheit"}, {"location": "New York, NY"}]
}
```